**Help desk here. One user can't get Chat in Claude Desktop to handle Word, Excel, or PowerPoint attachments or a very large PDF on Claude for Government. What's the checklist?**

Update Claude Desktop first. Next, have a tenant administrator or organization owner look up that user in **Compare config across levels** and confirm three things:

- **Claude Desktop home** isn't set to **Chat only**.
- **Advanced file analysis in Chat** is on.
- **Shell commands** is on.

If the device runs Windows, there are further checks. Confirm that the user is running the Claude Desktop that was installed from the `.msix` package, that the latest Windows update is installed, and that the device meets the Cowork virtualization requirements.